**Our agent marks every `refusal` stop as a dead turn and closes the job. With Resumable Messages on the Claude API, is that still right?**

No, a refused turn has a fallback. Resumable Messages is a beta (header `resumption-2026-10-08`) for continuing a turn across requests, and under it a different model can take over a refused turn. At a refusal, `stop_details.resumption` can have the type `available_on_other_model`, which is distinct from `available`, the type for an ordinary resume.

Whatever you do next, don't run the tool calls in a response whose `stop_reason` is `refusal`. Anthropic can also add new resumption types, so compare against exact values.

Supported models include `claude-opus-5-6`, `claude-sonnet-5-6` and `claude-haiku-5-5`. On Amazon Bedrock, the beta is not available in AWS GovCloud.